Retrieved documents accepted only through tool results, and `agent.message` events without citations: those limits identify which Claude product is in use. The Messages API is looser, allowing `search_result` blocks (citable developer content) in either a tool result or a user message. The stricter product is Managed Agents, where a tool must return the blocks and each one should have `citations.enabled` set to `true`, as in `"citations": {"enabled": true}`.